A graduate student writing about enterprise AI reads that companies in tightly regulated industries can run Claude agents as Salesforce customers. He wants to understand what arrangement is said to make that possible and where the model's traffic goes.

The explanation is Salesforce's trust boundary. According to Anthropic's Salesforce case study, originally published Oct 26 2026, Claude traffic stays within Salesforce-managed virtual private clouds under Salesforce's existing security controls. The case study says this is what lets regulated customers in financial services, healthcare, and life sciences run agents on Claude.

For his paper, the arrangement has two parts: the location, which is virtual private clouds that Salesforce manages, and the oversight, which is the security controls Salesforce already had. It traces to October 2025, when Salesforce named Claude the first model fully contained inside that boundary.